Which libraries can Claude rely on when a server-side job is mostly about handling files and general housekeeping? Seven cover file processing: openpyxl, xlsxwriter, pillow, pypdf, pdfplumber, python-docx and python-pptx. Four more are utilities, namely tqdm, python-dateutil, pytz and sqlite3. None of them needs to be installed, because they are already part of the sandboxed container that the Claude API's code execution tool provides.